While an MCP App inside Claude waits for its data, a spinner is the pattern to avoid for inline content, as it feels less native than the alternative. The better placeholder mirrors how the finished content will be laid out, which lets the real content replace it smoothly. That kind of placeholder is called a skeleton screen.